Marek updated Claude Code on his laptop yesterday and assumes that the Claude job in his GitHub repository now uses the same model. His workflow file doesn't name a model anywhere.

That assumption can be wrong. When no model is specified, the Claude Code GitHub Action leaves Claude Code on its default model, which depends on two things: Marek's account type and the Claude Code version that the action installs. The installed version can be older than the latest release.

To choose the model himself, he adds the `--model` argument to `claude_args`, the action input that carries CLI arguments:

```yaml
- uses: anthropics/claude-code-action@v1
  with:
    claude_args: "--model claude-sonnet-5"
```

The workflow step now asks for `claude-sonnet-5` by name instead of relying on the default.